**The `uuid` field on `UserMessage`**

`uuid` is a field that version 0.1.17 of the Python Claude Agent SDK added to the `UserMessage` response type. It gives direct access to the message identifiers needed for file checkpointing, the feature that reverts file changes made during a session back to a specific checkpoint. The addition made the `rewind_files()` method easier to use, since that method takes a `user_message_id`.